**Does `access: "read_only"` make the directory read-only at the filesystem level in my self-hosted Managed Agents container?**

No, the local files can still be changed through `bash`. For a memory store attached to a self-hosted Claude Managed Agents session with `access: "read_only"`, the protection comes from three places:

- The `write` and `edit` tools refuse changes under the store's directory.
- The worker uploads nothing from that directory.
- The memory-store endpoints reject writes made with the session's `secret`, the per-session credential on the work item.

A shell command that rewrites one of those files isn't blocked, but its effect stays inside the sandbox. The edit never syncs to the store, and the next remote change overwrites it.